`platform.claude.com/spending/cost` opens the Cost page of the Claude Console, which is used to track Claude API spend. It is useful for organizations that want to use the monthly API credits from a Claude Max, Ultra, or Team plan efficiently, alongside checking pricing. It is separate from the Billing page at `platform.claude.com/spending/billing`, where the included credits are listed under Promotional credits with their amount and expiry date.